# The k12-lesson-differentiation Skill: An Overview

Anthropic's GitHub repository anthropics/k12-teacher-skills holds the source code and evaluation framework for four agent skills that are included with Claude for Teachers. One of them, `k12-lesson-differentiation`, takes an existing K-12 lesson in math, ELA, science or social studies and adapts it for students at three proficiency levels: below, at and above grade level. Each level is called a tier.

The skill draws its approach from research-based differentiation principles. It names two foundations: the Tomlinson framework and subject-specific access design.

Its deliverable is a package of four documents. One is a teacher-facing differentiation plan, where "teacher-facing" means written for the teacher who is using Claude and not for that teacher's students. The other three are student-ready tier documents, one for each proficiency level. All four are editable and printable, and they arrive in a single output turn. Content that the tiers have in common is written once, so the three student versions cannot drift apart.

The skill is defined in `plugin/skills/k12-lesson-differentiation/SKILL.md`. The front matter of that file carries its name and license line:

```yaml
name: k12-lesson-differentiation
license: "Copyright 2026 Anthropic, PBC · Copyright 2026 Learning Commons · SPDX-License-Identifier: Apache-2.0. Complete terms in LICENSE and NOTICE."
```

As that line shows, two parties hold the 2026 copyright, Anthropic, PBC and Learning Commons, and the skill is released under the Apache-2.0 license, with the complete terms in the LICENSE and NOTICE files.